**Our team deploys Claude across AWS, Google Cloud and Microsoft. Is reasoning between tool calls available everywhere we run?**

Interleaved thinking, as that feature is named, has stable availability on seven platforms:

1. Claude API
2. Amazon Bedrock
3. Amazon Bedrock (bedrock-runtime)
4. Claude Platform on AWS
5. Claude Models on Google Cloud (Anthropic managed)
6. Claude Models on Google Cloud (Google managed)
7. Microsoft Foundry

That gives you three AWS options, two on Google Cloud and one from Microsoft, alongside the Claude API. One exception follows the model rather than the host: on every platform listed, Claude Opus 4.5 and Claude Haiku 4.5 interleave only with the deprecated extended thinking and the `interleaved-thinking-2025-05-14` beta.